Before its spring release, a newsroom headline assistant adds a second Google Cloud project for a new region. Both projects call Claude Models on Google Cloud (Google managed), and both will label requests with the publisher they serve. The label is a user profile ID, which attributes a request to an end customer.

Linking comes first. The team links each project that sends user profile IDs to the organization that creates the profiles, then tells its Anthropic account team which projects it linked. A project can't be unlinked by the team itself, and the Verification Portal refuses one already linked to another organization. A company that offers zero data retention (ZDR) has an extra step: before linking a project for end customers who aren't eligible, it checks how to keep ZDR off a Google Cloud project.